The per-round analyzer in eval hill-climbing on a Claude-powered app is the step that reads failures each round and names the "single behavior that most often costs the grade." Hill-climbing here means repeatedly running a fixed eval, reading failures, changing the codebase and running again. Because the analyzer always picks the largest failure bucket, it works worst-bucket-first. Its blind spot is the long tail: many small buckets of failures, each costing only one or two cases, which it never gets to.